A municipal developer named Sofia sees a yellow warning on the edit-protection row of her readiness report for a permit-tracking system and fears it blocks everything else.

It blocks nothing. Check 7 of the code-modernization plugin's modernize-preflight command is ✅ or ⚠️, never ❌, and changes no command's verdict. A ⚠️ means no deny rule was found, or a symlink's target is not covered. The command then prints this snippet for the project's `.claude/settings.json`, merged into `permissions.deny` if that list exists:

```json
{ "permissions": { "deny": ["Edit(/legacy/**)"] } }
```

When `legacy/$system`, the old code's folder, is a symlink, it adds `Edit(//<real path of the target>/**)`. On ✅ with a bare `Edit` deny, it notes that the rule also blocks `analysis/` and `modernized/`, where commands write. It quotes only the file and the rule, because user settings can hold credentials.